`read:claude_tag` and `write:claude_tag` are the two API key scopes of the Claude Tag API, a beta for Claude Enterprise organizations only. The first is needed for a read and the second for a change. If the key lacks the scope that an endpoint requires, the response is `403` with `api_key_scope_missing` and this message:

```text
the API key lacks the scope this request needs: `read:claude_tag` for a read, `write:claude_tag` for a change
```

Resend the request with a key that holds the right scope.